**Q: What makes a good assertion for an Agent Skill eval? Examples please.**

An assertion is a verifiable statement about what the skill's output should contain or achieve, and a good one gives the grader something definite to check. Three kinds work well:

- **Programmatically verifiable:** "The output file is valid JSON". Code can confirm it.
- **Specific and observable:** "The bar chart has labeled axes". You can look at the output and see whether it holds.
- **Countable:** "The report includes at least 3 recommendations". Grading comes down to counting items.

Each of these can be marked PASS or FAIL with evidence taken from the output itself. When drafting a new assertion for your skill, check whether it can be run as code, observed directly, or counted.